# Troubleshooting: thinking blocks rejected or missing on Claude Fable 5.2

This entry applies to Messages API code that builds the `messages` array itself. A `thinking` block from Claude Fable 5.2 is valid only against the `system` prompt, `tools` and messages that preceded it. The API verifies this with a prefix check.

**Symptom: a 400 error that retrying doesn't clear.**
*Likely cause:* something earlier in the conversation was edited.
*Diagnosis:* send a session to `claude-fable-5-2` with the beta header `thinking-binding-controls-2026-08-01` and `prefix_mismatch_behavior: "drop_block"`. Log `input_transformations`. Each `prefix_binding_mismatch` entry marks something to fix.
*Fix:* make the history append-only. Freeze `system` and `tools` when the session starts, and trim context on the server. For changes mid-session, send `role: "system"` messages on platforms that support them.

**Symptom: output tokens rose after enabling `"drop_block"` in production.**
Dropping blocks can raise output tokens, which is why `"drop_block"` is a stopgap for use while the edits are being repaired. The default is `"error"`. Watch the 400 errors under `"error"`, or the `input_transformations` entries under `"drop_block"`.

**Symptom: reasoning is gone after a model switch.**
When a router or fallback sends a Claude Fable 5.2 conversation to Claude Fable 5, the older model runs without the Claude Fable 5.2 blocks. This is expected. Continue returning every `thinking` block unchanged on each turn, empty ones included.

**Symptom: reasoning is gone when replaying stored conversations.**
Claude Fable 5.2 thinking blocks produced by another account are dropped by the API. Replay each conversation through its originating account or one linked to it.